**A service status post every morning**

For a daily morning post in Slack that lists each service on its own line, as green or with the problem and its start time, one message is enough:

```text
@Claude every morning at 7, check the service dashboards and post one line per service: green, or what's off and since when.
```

Claude Tag treats this as a recurring dashboard check and keeps posting on that schedule. It reads the dashboards through the channel's required Monitoring connection, for example Datadog, Sentry or PagerDuty.